Remove Plugin Installation Setting is an endpoint of Anthropic's Plugins API, which is available to Claude Enterprise organizations only. It is called with the DELETE method:

```
DELETE /v1/organizations/plugins/{plugin_id}/installation_settings/{target}
```

The call deletes the installation setting that an organization-owned Plugin holds for one target. That target is either the whole organization or a single RBAC Group, as given in the `target` part of the path. A member-owned Plugin is not covered, and a request for one returns 404.